Lucas, a high school robotics mentor, has several long strings copied from the Discord Developer Portal and can't tell which one the Claude Code setup is asking for.

According to the `/discord:configure` skill in the Discord plugin from Anthropic's `claude-plugins-official` repository, a Discord bot token is a long base64-like string, typically starting with `MT` or `Nz`. Those prefixes are typical, so they help him spot a likely candidate but are not a guarantee.

The token is generated in the Developer Portal under Bot → Reset Token, and it is shown only once, so Lucas should copy it as soon as it appears. He then hands it to the skill as the argument:

```
/discord:configure <token>
```